Claude can't reach a private repository from a backend team's Slack channel. The team's admin tries allowing GitHub's hostname in a bundle, and nothing changes.

In an Anthropic-hosted Claude Tag environment, GitHub API requests and git operations travel through a separate GitHub proxy. Domain entries, connectors, and the environment's network access setting don't govern them, which is why the new hostname had no effect. The GitHub proxy limits these requests to the repositories granted to the channel, so the fix is to grant the repository. One way is to open a bundle that applies to the channel, click **Add** under **What's in it**, and choose **Repository**.

There is one exception to the limit: git may still be able to clone public repositories that weren't granted. Sessions behind a self-hosted Agent Proxy have their own git and GitHub limits to check.